Create Plugin Version is the Claude Plugins API endpoint that adds a new version to a Plugin owned by an organization. The caller uploads the new version's files to this route:

```
POST /v1/organizations/plugins/{plugin_id}/versions
```

The one path parameter, `plugin_id`, is a string holding the Plugin's ID, which carries the prefix `plugin_`, as in `plugin_01JyHfbRkZvD1gW7oTqXc3Ne`. Only Claude Enterprise organizations can use the Plugins API; Claude Platform (Claude Console) organizations and organizations with HIPAA readiness enabled cannot.